**Smallest valid `tool_result` messages for the Claude API**

A `tool_result` block returns a client tool's outcome to Claude inside a `user` message. In its minimal successful form, it names the call it answers through `tool_use_id` and gives a string as `content`:

```json
{"role": "user", "content": [{"type": "tool_result", "tool_use_id": "toolu_01A09q90qw90lq917835lq9", "content": "15 degrees"}]}
```

The block's `content` is optional, so an empty result shrinks to two fields:

```json
{"type": "tool_result", "tool_use_id": "toolu_01A09q90qw90lq917835lq9"}
```